Keeping an API-only instruction out of a docs-only Claude Code session takes one frontmatter field in the rule's markdown file. Listing patterns under `paths:` makes the instruction load only once Claude reads a matching file, for instance one within `src/api/`:

```
---
paths:
  - "src/api/**"
  - "**/*.handler.ts"
---
```

A rule written with this field is called a path-scoped rule.